**`member_gained_count` and `member_lost_count`**

`member_gained_count` and `member_lost_count` appear on the `claude_artifact_folder_moved` activity in the Claude Compliance API feed (`GET /v1/compliance/activities`). Both consider folders that contain the moved folder, directly or through other folders. `member_gained_count` counts people with whom such a folder was individually shared after the move when none was before; `member_lost_count` counts the reverse. Access only through a group or organization-wide sharing is not counted, so zero does not mean that nobody gained or lost access. People who are counted can have access another way, such as through the moved folder's own sharing. Each field is absent when it could not be determined.